Compliance API session transcripts, offered to Claude Enterprise organizations, show file contents through one route: the tool calls recorded in the transcript, and only as text. The two endpoint families treat non-text content differently. A local session (on a user's machine) displays a placeholder where such content was, while a remote session omits it. OpenTelemetry logging for Cowork and Claude Code records file paths, and Claude Code can capture the contents too when an optional, size-capped setting is used.